**Zoom Virtual Agent integration: what are the steps, start to finish?**

Seven steps make up the lifecycle, according to the virtual-agent skill of the Zoom plugin for Claude:

1. Provision the bot flow and the campaign/entry configuration.
2. Embed the SDK snippet and supply its runtime config.
3. Wait until the SDK is ready, then register event callbacks.
4. Start or show the engagement.
5. React to events.
6. If the app is a mobile wrapper, forward bridge events.
7. End the session and detach the handlers.

The SDK in these steps is the Zoom Campaign SDK (`zcc-sdk.js`). Step 6 applies to mobile wrappers only, while the other six steps are stated without that condition.